A newly hired commercial lawyer at a logistics company knows her department already has a document saying who can approve which deals, and she would rather not retype it while setting up a contract-review tool. In the commercial-legal plugin from Anthropic's claude-for-legal GitHub repository, the setup conversation is the cold-start-interview skill, and its Part 3 covers escalation in about 1-2 minutes. The skill tells Claude to check for paperwork before asking any questions: "Do you have an escalation matrix, approval thresholds document, or delegation of authority you can share?" A version set at the team or department level is the one Claude is told to prefer. She can paste it or link it. Claude is to use that shared policy as the baseline and ask about her personal overrides separately.